Six strings sit in a pottery-supply shop's Python project: a persona for the assistant, shop facts, clay details, glaze details, sample chats and house rules. The developer does not know which order to use, or whether the persona belongs with the rest.

The Acme Insurance example in Anthropic's customer support agent guide for Claude offers a template. Its combined string, `TASK_SPECIFIC_INSTRUCTIONS`, begins with three blocks of static context: general company information, then car insurance, then electric car insurance. `EXAMPLES` is fourth and `ADDITIONAL_GUARDRAILS` is last. `IDENTITY`, the role description written for the system prompt, is not in the list. The guide advises putting the bulk of prompt content in the first `User` turn, with role prompting as the only exception.

```python
TASK_SPECIFIC_INSTRUCTIONS = " ".join(
    [STATIC_SHOP, STATIC_CLAY, STATIC_GLAZE, EXAMPLES, ADDITIONAL_GUARDRAILS]
)
```

The shop's persona stays outside this join and serves as the system prompt.